For a city bus timetable auditor on `claude-opus-5-5`, an engineer wants to know what the model actually reads when it asks which pages are open. She was about to format the list herself.

The Claude API's browser use tool (`browser_toolset_20260801`) does that formatting. Her code answers `list_tabs` with only a `browser_state` block, the structured inventory of tabs, and the API renders a heading plus one line per tab:

```text
Available tabs:
  • tab_id tab-1: "Documentation" (https://example.com/docs) (current)
  • tab_id tab-2: "Pricing" (https://example.com/pricing)
```

Each line begins with two spaces of indentation, then a bullet, the identifier, the quoted title, and the URL in parentheses. The `(current)` suffix goes solely on the tab marked `"active": true`. When every timetable page has been closed and `tabs` is an empty array, the rendered text is `No tabs available`.